The Claude API offers keep-tail compaction in beta through the Messages API. The feature summarizes older turns and keeps recent turns word for word after the summary. Supported models there are Claude Fable 5.2, 5.1 and 5; Claude Mythos 5.2, 5.1 and 5; Claude Mythos Preview; Claude Opus 5.6, 5.5, 5, 4.8, 4.7 and 4.6; Claude Sonnet 5.6, 5.5, 5 and 4.6; and Claude Haiku 5.5. No other platform lists Claude Mythos Preview for this feature.